**Q: I'd like to try the Claude Messages API from a terminal before writing any code. What does a curl call look like?**

POST to `https://api.anthropic.com/v1/messages` with three headers: the content type, the API version and your API key as a bearer token. This call uses the model `claude-opus-5-5`:

```bash
curl https://api.anthropic.com/v1/messages \
    -H 'Content-Type: application/json' \
    -H 'anthropic-version: 2026-10-21' \
    -H "Authorization: Bearer $ANTHROPIC_API_KEY" \
    --max-time 600 \
    -d '{
          "max_tokens": 1024,
          "messages": [{"content": "Hello, world", "role": "user"}],
          "model": "claude-opus-5-5",
          "stream": false,
          "system": [{"text": "Today'\''s date is 2024-06-01.", "type": "text"}],
          "thinking": {"type": "adaptive"}
        }'
```

Here `max_tokens` is the most tokens to generate before stopping, and `messages` holds the conversation so far, in this case one `user` turn. The `system` field is an array with one `text` block, `stream` is `false`, and `thinking` is set to `adaptive`. The `'\''` sequence puts an apostrophe inside the shell's single-quoted string.